The Harvey MCP server for Claude provides five tools, as shown on Harvey's page in the Claude marketplace. Three of them begin with "Ask": Ask Harvey, Ask Harvey About Vault Project, and Ask Harvey With Knowledge Source. The other two begin with "List" and are the server's discovery tools: List Vault Projects and List Knowledge Sources.